After an Owner or Primary Owner enables the merged chat and Cowork experience across a Claude Enterprise organization, some members may not see it. A refresh of the Claude app is the step for those who don't see it immediately. Role is the other factor: the organization setting covers User, Admin, Owner and Primary Owner, but a custom role must itself include the capability. Both the organization setting and the role capability are named Chat and Cowork unified.